A single approval from the seller settles four things at once: which contacts, which sequence, which sender and which final message snippets. Claude is to state that enrolling sends real outreach on the sequence's schedule. This path fits up to 10 named contacts, and a larger group or a filter goes to the contact-actions skill instead. For the cases it keeps, the compose-outreach skill in the partner-built Common Room plugin calls `commonroom_enroll_in_sequence` with `contactIds` and the edited messages.